Can a single Claude Managed Agents agent use the agent toolset and an MCP server's tools together? It can, and the Go SDK (beta) expresses this with two entries in the same slice. The agent toolset is one entry, filled in through `OfAgentToolset20260401`, and the MCP tools are a second entry, filled in through `OfMCPToolset`. Both have the union type `anthropic.BetaAgentNewParamsToolUnion`, and the slice is assigned to `Tools` in `anthropic.BetaAgentNewParams`.

```go
agentTools := anthropic.BetaAgentNewParamsToolUnion{
    OfAgentToolset20260401: &anthropic.BetaManagedAgentsAgentToolset20260401Params{
        DefaultConfig: anthropic.BetaManagedAgentsAgentToolsetDefaultConfigParams{
            PermissionPolicy: anthropic.BetaManagedAgentsAgentToolsetDefaultConfigParamsPermissionPolicyUnion{
                OfAuto: &anthropic.BetaManagedAgentsAutoPolicyParam{},
            },
        },
    },
}
mcpTools := anthropic.BetaAgentNewParamsToolUnion{
    OfMCPToolset: &anthropic.BetaManagedAgentsMCPToolsetParams{MCPServerName: "github"},
}
tools := []anthropic.BetaAgentNewParamsToolUnion{agentTools, mcpTools}
```